**Q: Am I right that Anthropic has actual educators on staff writing its AI learning material?**

Yes. In its August 20, 2026 post on Claude Academy, its platform for AI instruction, Anthropic said it has a team of educators dedicated to creating educational materials about how to use AI "safely, effectively, and with intention." The company linked this to the size of its audience: by its account, millions of people visit Anthropic.com every month to learn how to use AI, and Anthropic said it considers that "a tremendous responsibility."